**`systemPrompt` / `system_prompt` (Claude Agent SDK)**

`systemPrompt` is the Claude Agent SDK option that sets the agent's instructions. That camelCase spelling belongs to the TypeScript `Options` object, and Python's `ClaudeAgentOptions` writes it as `system_prompt`. The field travels in the options object passed to `query()` when a session starts, separately from the `prompt` argument that carries the task, such as "Summarize the open TODOs in this repo".